`Anthropic\Client`, the client class of the Anthropic PHP SDK, finds its own credentials when it is constructed with an empty argument list. It resolves them from the environment: `ANTHROPIC_API_KEY`, or `ANTHROPIC_AUTH_TOKEN`, or a profile created by `ant auth login` in the Anthropic CLI. For local development with Claude Managed Agents, this form is preferred, and a key should not be hardcoded.

```php
use Anthropic\Client;

$client = new Client();
```